**An adviser who runs her own company**

A biotech instruments startup gave a seat to an outside adviser, who heads her own firm and holds the top role in that firm's Claude organization. When her tablet goes missing, the startup's developer assumes that his tool can't log her out and starts drafting a request to her instead.

He can make the call. The Claude Enterprise Admin API's beta endpoint `POST /v1/organizations/users/{user_id}/sign_out` refuses a primary owner with 400 `cannot_sign_out_primary_owner`, but it checks only the role held in the organization that sends the request. She is an ordinary member at the startup, so a `write:members` key from the startup signs her out, although she is primary owner elsewhere.

He should warn her first if he can: sessions and trusted devices belong to her account, so she is also signed out in her own organization.